**Relativity plugin: workspace tools**

Relativity, a plugin in the Claude marketplace, manages RelativityOne workspaces with the following tools:

```
relone_list_workspaces
relone_get_workspace
relone_create_workspace
relone_edit_workspace
relone_list_workspace_templates
```

Their names cover listing workspaces, getting one workspace, creating a workspace, editing a workspace and listing workspace templates. Managing workspaces is one of the four RelativityOne tasks that the plugin's listing describes, alongside standing up matters, governing access and analyzing usage.